A backend developer wrote a script that probes her team's OpenTelemetry collector through Anthropic and prints "OK" whenever the HTTP status is 200. It printed "OK" this morning even though the collector was rejecting requests.

The script is reading the wrong thing. It calls the Claude API's Test a Telemetry Destination endpoint, which sends one test span to a registered destination and reports the answer:

```
POST /v1/organizations/telemetry_destinations/{destination_id}/test
```

This endpoint returns status 200 whether or not the destination answered with a 2xx status. The outcome is in the response's `result`, which has the type `success`, or the type `failure` with the reason in `error`. To fix the script, she should check the type of `result` instead of relying on the status code, and print `error` when the type is `failure` so that the reason is visible.